**Q: When does the Cowork task cleanup actually run? Found an old laptop with tasks way past our limit.**

Under the HIPAA configuration, Claude Desktop looks for inactive Cowork (local mode) tasks to delete after it starts, then every six hours while it stays open. The check needs all five of these conditions:

* Claude Desktop is open.
* The member who owns the tasks is signed in.
* That member is switched to your organization.
* The computer is online.
* Claude Desktop can read `cleanupPeriodDays`, the retention period in days.

That laptop would have kept its tasks if nobody opened the app, if it was offline, if the member signed out, or if the member stayed switched to another organization. An unreadable `cleanupPeriodDays` setting also stops the check.